A travel itinerary planner on the Claude API went through a round of speed tests in which the definition of "good enough" drifted each time a favourite setup fell short. For the second attempt the team runs a measured latency search, comparing many latency changes on their eval, and adopts its record-keeping order.

The plan and the decision rules go into the report file before the first comparison is made. As the search moves through its stages, each stage's results are written down before anyone reads the next stage's results. This ordering means that no rule gets chosen after its result has been seen.

Rules can still change. If the team later decides, say, that a different percentile suits their users better, the revised rule goes into the report with its reason written beside it.